**Q: Can Claude Code work on several things at once without cluttering my chat?**

Yes. Claude Code can delegate to subagents, which take on independent work in parallel while your main conversation stays focused. The condition to notice is "independent": this delegation is meant for pieces of work that can proceed separately from one another.

Delegation to subagents is one of Claude Code's built-in behaviors, alongside auto mode (running commands without approval for each one) and automatic compaction of long conversations. Those defaults are part of why a plain prompt in a fresh session does the right thing in most cases, with no setup on your part.